A salon that wants to know who missed a visit can get that list from the Beauty Salon CRM by MakeBox plugin for Claude. It can also have attendance noted, covering who came and who did not, have the next day's visits confirmed, and have a friendly message written that offers a new time. The component responsible for all of this is salon-no-shows.